A security check might need to cover just the changes in a git repository, a single file, or a whole project. All three scopes of vulnerability scan are supported by one plugin in the Claude marketplace, with the condition that the source content it scans is sent to Black Duck's remote analysis endpoint and processed there. That plugin is Black Duck Security Scanner, which scans via Black Duck Signal.